A client service associate remembers that a family mentioned sending over some paperwork recently, and the lead advisor wants to know what arrived before tomorrow's annual review. When the advisor runs `/pre-meeting`, a skill in Anthropic's Claude for Financial Advisors plugin that builds a client review prep document, Claude is told to check the estate platform for this. Wealth.com is the example platform that the skill names.

Claude reads the platform's document inventory and pulls the documents uploaded within the review window, the period that the review covers. Each document comes with its type and its dates, as the platform reports them. For this annual review, the list is limited to uploads in that window, unlike the tax look-back report, which always covers the most recent filed tax year.